**Three coworkers, three kinds of Google credentials**

At a small game studio, three developers want Claude Code billed through the studio's Google Cloud project. Hana already uses `gcloud` daily. Pieter was given a key file for a service account. Sam works on a machine where Google credentials are already present in the environment. They expect that two of them will have to change how they log in.

Claude Code's login wizard for Google Cloud's Agent Platform (formerly Vertex AI) accepts all three. Each person runs `claude`, selects **3rd-party platform**, then **Google Vertex AI**, and chooses how to authenticate to Google Cloud:

* Application Default Credentials from `gcloud`, which fits Hana
* A service account key file, which fits Pieter
* Credentials already in the environment, which fits Sam

The wizard then asks for the project and region.